The founder of a three-person houseplant-subscription startup holds the organization admin role on Claude Platform. She needs several credentials this week, including one for a care-tips bot and one for her own experiments, and wonders whether she must first add herself to each workspace with a special role.

She doesn't. An organization admin can create all the types of Developer API key:

* **Service account keys:** organization admins alone create these, so the bot's key is her job.
* **Personal keys scoped to the organization:** open to organization admins and organization developers.
* **Personal keys scoped to one workspace:** these need a workspace role such as Workspace Admin, which organization admins have in every workspace.
* **Workspace keys:** the same Workspace Admin role covers them, but they're legacy, so new integrations should use a personal or service account key.